On-demand compaction emits two block events when its response is streamed: `content_block_start`, which already contains the complete `compaction` block with its summary and signature, and then `content_block_stop`. No `content_block_delta` event is sent between them. `ping` events may arrive before the first or between the two. The feature is a Claude API beta (header `compact-2026-09-04`) that summarizes a conversation when the application requests it.